External market data is one of the required inputs to Task 4 (Chart Generation) of the initiating-coverage skill in Anthropic's anthropics/financial-services repository. It comes in two parts. Historical stock price data supports chart 01, with Yahoo Finance and Bloomberg named as places to get it; if the data is missing, the instruction is to gather it from those or similar sources. Historical valuation multiples support chart 34 and are marked optional.